**Two briefs compared: `/alts-brief` and `/estate-and-tax-brief`**

Anthropic's Claude for Financial Advisors plugin for Claude Cowork includes two skills, or ready-to-run workflows, that produce briefs.

| | `/alts-brief` | `/estate-and-tax-brief` |
| :-- | :-- | :-- |
| Subject | A household's alternative investments | A client's estate plan and prior-year taxes |
| Measured against | The liquid book | Actual account titling and beneficiaries |
| Result | A meeting-ready read | A cross-check and a prior-year tax look-back |
| Optional addition | None listed | Follow-up tasks in the CRM (customer relationship management system) |

Skills draw on whichever connectors (links to third-party systems) are live, and several listed connectors cover related ground. For alternatives, iCapital brings holdings and performance across private funds, and CAIS lets advisors query fund data, review manager and fund performance, and see public and private holdings together. For estates, Wealth.com gives a structured view of each client's plan, including trust and will summaries and the full balance sheet.

Three more connectors deal with planning and tax. MoneyGuide carries a household's net worth, probability of success and goals. Conquest Planning brings its Strategic Advice Manager planning engine. J.P. Morgan Asset Management's 55ip lets advisors evaluate the tax impact of moving a client's holdings into a new portfolio.

Neither brief is advice. The plugin's README says it is not investment, legal or tax advice, and limits Claude to gathering, organizing, summarizing, comparing and presenting information. Judgment, the recommendation and the advice belong to the advisor.